Prompt caching applies to Claude Haiku 5.5 only once a prompt is long enough, and the minimum for this model is 512 tokens. Anything shorter is not cacheable. Length here is counted in tokens, and Claude Haiku 5.5 uses the newer tokenizer shared with Claude 4.7 and later models. The same text therefore counts as approximately 30 percent more tokens than it did on Claude Haiku 4.5, which affects whether a given prompt reaches 512.